To make the AWS client send an S3 upload in a form that Claude Tag's Agent Proxy can sign on a federated connection, have Claude edit the profile in `~/.aws/config` and retry. This applies when the error reads `chunked signing (<mode>) is not supported through the proxy`, and a failure that persists after the edit should go to Anthropic. One edit is enough: add `request_checksum_calculation = WHEN_REQUIRED`, as the reason text suggests, or delete this line:

```
payload_signing_enabled = true
```